To see the Claude API resources that a run of `ant apply` would leave untouched, or to read a field's complete value in the plan, ask the `ant` CLI for fuller output. The plan is the list of changes that the command prints for the resources described in your files. Unchanged resources and full field values both appear in it once you add `--verbose`, which can also be written `-v`.